At a company that makes property-management software, one group runs the tenant chat assistant and another experiments with lease summaries. Both use the Claude API under the same organization. A developer has written a counter in a shared database to stop the experiments from consuming too much, and it keeps drifting out of sync.

Claude Platform has two layers of limits that cover this. The first is service-configured limits, which the API enforces at the organization level, so they apply to the company as a whole. The second is user-configurable limits, which the organization can set itself for its workspaces.

The developer can put the lease experiments in their own workspace and set a limit on that workspace in place of the home-made counter. The organization-level limits continue to be enforced, since workspace limits come in addition to them.